**First day on the team. The admin side is finished and I've extracted the archive. What exactly do I type to get going with self-hosted Claude Managed Agents?**

Run two commands, substituting your server's URL in both. Start the login from the top of the extracted archive, then set the variable to the identical URL:

```bash
./cma-server-admin login https://cma.example.com
export ANTHROPIC_BASE_URL=https://cma.example.com
```

If your administrator registered a redirect URI other than `http://127.0.0.1/callback`, the login also needs a matching `-listen` flag.

Do the export in one terminal that you reserve for this server, and use the `ant` CLI there. Any new terminal needs the export again; otherwise `ant` can send requests and their secrets to `api.anthropic.com`. Don't start Claude Code or `docker compose` in the reserved terminal, since they read `ANTHROPIC_BASE_URL` as well.